Shopping by Supraise, a Claude plugin for shopping at major US retailers, lets a user build a cart over the course of a conversation with Claude. It also lets the user track orders. Both carts and orders need a Supraise account, and payment for what is in a cart is made on supraise.com.